In a smart-home assistant, Claude controls a thermostat by calling a tool that the developer defined. Occasionally the call omits the room, and the device handler throws an error. The developer already set a response schema in `output_config.format` and is puzzled that the bad calls continue.

That schema belongs to JSON outputs, one of the two structured outputs features on Claude Platform. It governs only Claude's direct output and does not apply to tool calls, so it cannot fix the thermostat arguments.

When invalid tool inputs are what break an application, the feature to use is the other one: strict tool use. The developer sets `strict: true` on the thermostat tool, which guarantees schema validation on tool names and inputs. The response schema can stay in place for Claude's final answer, since both features work in the same request.